The Claude Code Analytics API gives organizations programmatic access to usage metrics for Claude Code. Its data is aggregated by day and includes productivity metrics, tool usage statistics, and cost data. Anthropic launched the API on September 10, 2025. Because access is programmatic, an organization can retrieve these daily Claude Code figures from its own code.